`CLAUDE_CODE_PRINT_BG_WAIT_CEILING_MS=0` is the opt-out from a change to SDK sessions in Claude Code 2.1.333. From that version, an SDK session ends its background commands, monitors and wakeups once two conditions hold: the host is gone and no subagent runs.

```
CLAUDE_CODE_PRINT_BG_WAIT_CEILING_MS=0
```

As part of the same change, stream-json output adds `keep_alive` lines.